**Q: I log the last event of every streamed Claude API response, expecting token numbers there, and there aren't any. Does streaming not report usage?**

It does report usage, but one event earlier than you're looking. The event to watch is `message_delta`, which delivers message-level updates. In the raw Server-Sent Events stream it looks like this:

```
event: message_delta
data: {"type":"message_delta","delta":{"stop_reason":"end_turn"},"usage":{"output_tokens":12}}
```

`usage` is a sibling of `delta` at the top level of the payload, and here it shows 12 output tokens. The final event, `message_stop`, contains only its `type`. If you use the TypeScript SDK, you can also call `await stream.finalMessage()` and read `usage.output_tokens` from the message it returns.